One beta header fewer was needed in Claude API requests from August 13, 2025, for developers who cached prompts with a duration of one hour. Anthropic announced on that date that the header was no longer required for this option. The option in question is the 1-hour cache duration, which belongs to prompt caching.